**Q: We run our books in TRES Finance. Which settings does the tres-settings-management skill treat as dangerous to change, and why?**

Six of them. The skill, from the TRES Finance plugin for Claude Code, tells Claude to flag these as potentially dangerous and add a warning:

- `costBasisStrategy`: changing it mid-period can cause recalculations across the entire org.
- `disableAutoCommit`: stops all automatic data processing.
- `skipCostBasis`: disables cost basis entirely.
- `commitStrategy: SKIP_ALL`: fully disables a platform's data pipeline.
- `enableMultiEntity`: a structural change that is hard to reverse.
- `allowShort`: enables short positions in cost basis.

For `commitStrategy`, the flagged case is the value `SKIP_ALL`. The warning is added to the skill's normal process, in which Claude must still get explicit approval before applying a change.